**Q: My MCP client already handles tools. What does adding "prompt support" actually give me?**

It gives the client two abilities. The first is discovery: the client can ask an MCP (Model Context Protocol) server for a list of every prompt that the server offers. The second is retrieval: the client can request one particular prompt and get it back with variables already interpolated, meaning that the values you supplied have been inserted into the prompt text.

In a Python MCP client these abilities usually become two methods, `list_prompts` and `get_prompt`. As an illustration, a server might offer a prompt named "format" that expects a `doc_id`. Listing tells your client that "format" exists, and retrieving it with a document ID returns messages that include that specific ID.